Guessing has cost a freelancer an afternoon. He is extending an invoicing tool in Rust, has found the method he wants for his Claude agent work, `client.beta().vaults()`, and keeps trying `use` paths that sound plausible for its parameter types.

The Rust SDK arranges Claude Managed Agents (beta) types by resource. Whatever follows `client.beta()` in the method names the module that follows `anthropic::types::beta` in the import:

| Method | Types module |
|---|---|
| `client.beta().vaults()` | `anthropic::types::beta::vaults` |
| `client.beta().agents()` | `anthropic::types::beta::agents` |
| `client.beta().environments()` | `anthropic::types::beta::environments` |

So his types are in `anthropic::types::beta::vaults`. The pattern gives the module but not the type names inside it. For those, the crate's `api.md` and its source code list the exact spelling, and they should be looked up there rather than guessed.